**Handling `repository_renamed` with `current_names`**

`repository_renamed` is one of the status `400` repository errors in the Claude Tag API (beta; Claude Enterprise organizations only). The API raises it when a request adds an entry to a Bundle's repository list and that entry is what a renamed repository used to be called. The response supplies the replacement in `error.details.current_names`. Swap the outdated entry for that name, then submit the list once more.